After a request to delete personal data, the requester is shown both what is gone and what remains. One table records each deleted category, its system and the date of deletion. A second records each retained category, the reason and the date until which it is kept, for instance transaction records held under a cited legal obligation or backup snapshots due for deletion on the next rotation. A final statement names the third-party processors told to delete the data. This is the deletion-request response template in the dsar-response skill of Anthropic's claude-for-legal privacy-legal plugin.